**Which clients may change a workspace's trusted issuer**

The power to turn on Enterprise Managed Auth and set a customer workspace's trusted issuer goes to Claude and no other client. A connector's authorization server recognizes Claude as the client it registered for Claude, as `https://claude.ai/oauth/mcp-oauth-client-metadata`, or, on servers listing `private_key_jwt`, as that URL's `/confidential_client` form. Partial matches on the client ID or the redirect URI don't count, and a request that didn't ask for the permission doesn't receive it. The permission is the `ema_issuer:manage` scope used in express admin setup on Claude Team and Enterprise plans.